The person who runs training for new hires at an advisory firm is writing a handout and needs a short list of starter tasks to try with Claude's add-on for bankers. The Claude marketplace listing for the Investment Banking plugin names four example uses, each paired with a sample prompt, so she can take her list from there.

The first is CIM Builder, whose prompt asks for a draft Confidential Information Memorandum (CIM) for a mid-market healthcare company. The second is Strip Profile, whose prompt asks for a one-page company profile for a pitch book. Merger Model is the third, with a prompt for an accretion/dilution analysis of a $5B all-stock acquisition. Buyer List is the fourth, with a prompt for a universe of strategic and financial buyers for a B2B SaaS company. Her handout therefore has four headings: CIM Builder, Strip Profile, Merger Model and Buyer List.